**Troubleshooting: sign-up and first use of Claude Platform on AWS**

Claude Platform on AWS gives access to the Claude API through an AWS account, with Anthropic running the models. Sign-up begins in the AWS Console and continues in the Claude Console at `platform.claude.com`. The symptoms below appear in roughly the order a new customer meets them.

**The banner reads "Sign-up failed: Failed to enable OutboundWebIdentityFederation".** When this shows on the first submit, click **Continue** a second time. The IAM enablement can need a moment before it takes effect.

**The page seems frozen on "Sign-up in progress".** The banner is static and has no progress bar. AWS is provisioning the account, which takes a few minutes.

**The setup link leads to "Signed in as a different account".** Click **Log out and continue**. The page then authenticates you again with the email address that you entered.

**"Not found" flashes during sign-in.** The message might show briefly while the redirect runs, and you can dismiss it.

**The first API call returns `"Outbound web identity federation is disabled for your account"`.** This is the setup error seen most often. Outbound web identity federation is an AWS Security Token Service (STS) capability that the platform's gateway relies on: it calls `sts:GetWebIdentityToken` server-side to mint a JWT for Anthropic. AWS accounts have the capability off by default, and every request returns this message until it is enabled. One command fixes it for the whole account:

```bash
aws iam enable-outbound-web-identity-federation
```

**The call succeeded but the Usage page is empty.** Usage data can take a few minutes to reach the Claude Console, so check again shortly.